When Claude's response includes several tool calls, a Claude Enterprise organization's AI security server can rule on the whole group with a single allow or deny verdict, ahead of any of the calls running. This check is the Inference hooks `tool_call` event. Having **Check prompts and tool calls** on, as it is by default, is not enough to trigger it; the organization must also have **Validate tool calls** turned on.